**What can someone actually do with the `secret` that comes on a claimed work item? Self-hosted Claude Managed Agents.**

Two things, both tied to one session: post that session's events, and read or write the memory stores attached to that session. The value is a per-session credential, also known by its environment variable name `ANTHROPIC_WORK_SECRET`.

You never create it. Anthropic issues it on the work item when your worker claims that item from the environment's queue.

Handle it narrowly. Pass it only into the sandbox that serves that particular session, and keep it out of container images, shared volumes and logs. If you're tempted to print the whole claimed work item while debugging, remember that the `secret` is on it.